**Where the Anthropic SDK's OpenTelemetry spans originate**

The Anthropic SDK handles only one half of OpenTelemetry tracing: it emits spans, the records of its requests and of the tool uses that its tool runner runs, and it does so inside the developer's application. Delivery is a separate job. The OpenTelemetry exporter that belongs to the application takes those spans and sends them on to the observability platform, where they can be viewed.